While reviewing a colleague's shell script, a platform engineer notices that the request testing the company's encryption key carries no version header. He wonders whether to flag it as a bug, and what value to suggest if he asks for one.

The script calls Validate External Key, a beta organization endpoint of the Claude API that checks an external key config against the customer's KMS (key management service). On this endpoint the `anthropic-version` header is an optional string, so leaving it out is allowed. If he wants the script to match Anthropic's curl examples for the endpoint, those send `anthropic-version: 2026-10-21`:

```bash
curl https://api.anthropic.com/v1/organizations/external_keys/$EXTERNAL_KEY_ID/validate \
    -X POST \
    -H 'Content-Length: 0' \
    -H 'anthropic-version: 2026-10-21' \
    -H "Authorization: Bearer $ANTHROPIC_API_KEY"
```

The Google Cloud (Anthropic managed) example uses the same header value.